SEP-1686, the Tasks proposal for the Model Context Protocol (MCP) created on 2025-10-20, described Amazon's internal test infrastructure, which ran thousands of cases, integration tests and performance benchmarks behind an MCP server. The server had no way to run a suite and stream its logs simultaneously except through one tool call lasting hours, and that call would time out on the client or on the server. As a result, agents could not look into test failures until the whole suite had completed, potentially hours later.